**Q: I switched models partway through one conversation and edited an earlier turn in another. Both lost thinking blocks, with different reasons. What do `model_binding_mismatch` and `prefix_binding_mismatch` mean?**

Both are `reason` values on `thinking_dropped` entries, which the beta Messages API returns in `input_transformations` when a block was removed from the prompt (header `anthropic-beta: thinking-binding-controls-2026-08-01`).

`model_binding_mismatch` says the block was created by a model whose reasoning the requested model may not read. `prefix_binding_mismatch` says the conversation before the block differs from the conversation in which it was created.

A prefix removal also reaches further than one block. The rest of that turn's consecutive thinking blocks are removed with it, and each of them is reported with the reason `prefix_binding_mismatch`.